Some firms use Claude in Excel, PowerPoint, Word and Outlook by way of the Microsoft 365 add-in and want it backed by their own cloud rather than Anthropic's API. The supported options for that cloud are Vertex AI, Bedrock and an internal LLM gateway. Claude for Financial Services (anthropics/financial-services) ships admin tooling to provision the add-in this way, kept in the directory `claude-for-msft-365-install/`.